**What can Claude physically do in the code execution sandbox? I want the capability list before I design prompts.**

There are two capabilities, and both arrive automatically when the code execution tool is part of a Claude API request:

- **Bash commands** run shell commands for system operations.
- **File operations** create, view and edit files directly, which includes writing code.

Nothing restricts a request to one kind. A supported model such as `claude-opus-5-6` can mix them in any combination within a single request: view a log file, write a parser for it, run the parser from the shell, and edit the script if the output looks wrong. The base version, `code_execution_20250825`, supports both capabilities. Design your prompts around the sandbox's limit as well, since the container has no internet access.